**`--disallowedTools`, `--tools`, and `--allowedTools` in agent teams**

`--disallowedTools`, `--tools`, and `--allowedTools` all apply to an in-process teammate in a Claude Code agent team, because it runs under the lead session's live allow and deny rules. A split-pane teammate, which has its own pane, starts with the lead's command-line deny rules and tool list from `--disallowedTools` and `--tools`; this requires Claude Code v2.1.309 or later. `--allowedTools` isn't passed to split-pane teammates. Agent teams are experimental and need `CLAUDE_CODE_EXPERIMENTAL_AGENT_TEAMS=1`.